**Hi all! Is there an event that shows when someone asks to wipe a product's data for the whole org? And does it say which product?**

Yes to both. The Claude Compliance API has the activity type `org_product_data_deletion_requested`, which records that deletion of a product's data for all members of the organization was requested. Its `product` field is required and names the product whose data is to be deleted. Two values are possible: `"claude_duet"` and `"unspecified"`. Note that this activity describes the request for deletion. You can list these events alone with a type filter:

```
GET /v1/compliance/activities?activity_types[]=org_product_data_deletion_requested
```